**What does the `status` skill in the claude-for-legal legal-clinic plugin actually produce?**

It writes a case status summary for whichever reader you pick. The skill is part of the legal-clinic plugin in Anthropic's GitHub repository anthropics/claude-for-legal, and it works from a single set of case notes. Three versions are available: a client-facing one in plain language, an internal one for the supervising professor, and a court-ready one in formal caption format that follows local rules. The underlying facts do not change between versions. What changes is the framing and how deep the summary goes, or as the skill's own description puts it, "Same facts, different framing and depth."